**Q: New to the Claude API. My function ran and returned a Python dict. What shape do I send back, and how does Claude know which call it belongs to?**

Wrap the output in a `tool_result` block with three fields: `type`, `tool_use_id` and `content`. The link to the original call is `tool_use_id`, which you set to the `id` of the `tool_use` block, the block in which Claude asked for the tool. For the content, serialize your dict to a JSON string with `json.dumps`.

This is the form used in the Claude Cookbook example of extended thinking with tools on Claude Sonnet 5.5, using the Anthropic Python SDK:

```python
{
    "type": "tool_result",
    "tool_use_id": tool_use_block.id,
    "content": json.dumps(tool_result),
}
```

`tool_use_block` is the request from `response.content`, and `tool_result` is your dict, for example `{"temperature": 65, "condition": "Rainy"}`.